**Saving a server under a name with the MCP Inspector CLI**

To keep a server definition in the MCP Inspector's catalog so that it can be selected by name, write the target after `--cli`, pass each environment value with `-e`, and put the chosen name in `--server`. The method that performs the write is `servers/add`. It needs a writable catalog, so `--config` does not work here, and `-e` values are rejected when the secret store is in-memory.

```bash
mcp-inspector --cli node build/index.js -e API_KEY=secret --method servers/add --server my-server
```